**Leaving nothing stored as `v1alpha1`**

Every Agent Sandbox object on the GKE cluster, in any namespace, has to be stored in the new API version before `v1alpha1` disappears. One loop reaches all of them, so other applications that rely on Agent Sandbox need their objects migrated beforehand. It then sends an empty patch to each sandbox, claim, template and warm pool:

```bash
for type in sandboxes.agents.x-k8s.io sandboxclaims.extensions.agents.x-k8s.io \
  sandboxtemplates.extensions.agents.x-k8s.io \
  sandboxwarmpools.extensions.agents.x-k8s.io; do
  kubectl get "$type" -A \
    -o jsonpath='{range .items[*]}{.metadata.namespace} {.metadata.name}{"\n"}{end}' |
    while read -r namespace name; do
      kubectl -n "$namespace" patch "$type" "$name" --type=merge -p '{}'
    done
done
```

In the self-hosted Claude Managed Agents move to `v1beta1`, this is step 4.